**SEP-2549 on serving stale responses**

SEP-2549, "TTL for List Results", is a Model Context Protocol (MCP) proposal created on 2026-04-09 with Final status. Among its caching rules, it says clients MAY serve stale responses, meaning cached results whose `ttlMs` time-to-live has expired, if errors occur while re-fetching them. Network issues and server downtime are its examples. The TTL is a hint for how long a client can safely rely on the data, and real-world conditions may call for flexibility. Authoritative requirements live in the current MCP specification.